# Briefing: What Is Already in Place and What You Supply for the Claude Cookbooks RAG Evaluation

**Subject.** The folder `capabilities/retrieval_augmented_generation` in Anthropic's claude-cookbooks GitHub repository is a cookbook on Retrieval Augmented Generation (RAG). Its aim is to show how to enhance Claude's capabilities with domain-specific knowledge. It ships a tutorial notebook (`guide.ipynb`), data files (`data/`) and evaluation scripts that use Promptfoo (`evaluation/`).

**Already in place.** The Promptfoo setup has been done. According to the evaluation README, there is no need to run `npx promptfoo@latest init` for this example, since the `evaluation` directory already has an initialized config file. The `VectorDB` class, which is necessary for RAG, is also provided; its definition is in `vectordb.py`. The end-to-end evaluation's prompt functions, which build the prompts that Promptfoo sends, are written in Python so that they can reuse this class.

**What you supply.** Two API keys must be defined as environment variables before any evaluation is run:

```
export ANTHROPIC_API_KEY=YOUR_API_KEY
export VOYAGE_API_KEY=YOUR_API_KEY
```

**What can vary.** The choice of model is open to experiment. In the notebook, the model was Claude Haiku with default sampling settings. Promptfoo's providers allow connections to many different LLMs across different platforms, and the cookbook's end-to-end evaluation uses Promptfoo to try different models.